Ranked from cheapest to dearest per attempt, the four setups in Anthropic's 134-task coding test on Claude Managed Agents also rank from lowest to highest pass rate. At $1.84 USD and 63.0% sits Claude Opus 5.5 working alone at `low` effort. Next, $3.27 USD and 67.9% belong to Claude Opus 5.5 at `medium` orchestrating Claude Haiku 5.5 subagents at `medium` under a 113-word delegation prompt; dropping that prompt gave $3.35 USD and 68.8%. The top result, 72.1% for $4.78 USD, came from Claude Opus 5.5 alone at its default `medium`. Session runtime is excluded from the costs.